`strict: true` on a Claude API tool definition keeps the tool's arguments valid against its schema when the response's `stop_reason` is `tool_use`. This holds with `tool_choice: {"type": "auto"}`, so it is useful on models that reject forced tool use, such as Claude Opus 5.6. Pairing `strict: true` with `tool_choice` `{"type": "any"}`, which requires at least one tool call, applies only on models that support forced tool use, such as Claude Opus 5 and Claude Fable 5.